A computer science student, Amira, is writing a note-taking bot for her study group's Zoom sessions. She holds raw sound bytes in memory and is unsure how to package them before sending them to the speech-to-text provider.

According to the Linux transcription bot guide in the Zoom plugin (partner-built/zoom-plugin in anthropics/knowledge-work-plugins), AssemblyAI expects base64-encoded audio. For that reason the example `send_audio` method takes the PCM buffer, the raw audio delivered by the Zoom Meeting SDK, encodes it as base64 text, and sends it over the WebSocket inside a JSON object of the form `{"audio_data": encoded}`.

```cpp
void send_audio(char* buffer, size_t len, uint32_t sample_rate, uint32_t channels) {
    std::string encoded = base64_encode((unsigned char*)buffer, len);

    json audio_data = {
        {"audio_data", encoded}
    };

    ws.send(audio_data.dump());
}
```

The method accepts `sample_rate` and `channels`, but the JSON message in the example carries only the `audio_data` field.